The owner of a small moving company needs a customer's signature on a quote. The customer is in his seventies, dislikes downloading anything, and has already said he will not create another password. The owner wonders how much setup an electronic signature would demand of him.

With RIA Sign, the WhatsApp signing plugin in the Claude marketplace, the customer has nothing to install and no account to open. The signature request arrives on WhatsApp, and he signs in one of two places: inside a native WhatsApp Flow or on a mobile web page. The account requirement falls on the sender's side only, since the owner authenticates the plugin with a RIA Sign account through OAuth. Signers themselves need no app install and no account.